# Annotated trace: one desktop session under the Python tool runner

This trace follows an illustrative run of the computer toolset, a beta feature of the Claude Python SDK. `MyDesktop` subclasses `BetaAbstractComputerToolset20260801`, `display` is your own desktop wrapper, `ask_user()` is your own prompt to a person, and `client` is an `Anthropic()` client.

```python
with MyDesktop(
    display,
    confirm=lambda context: ask_user(f'Allow the "{context.member}" tool?'),
) as desktop:
    runner = client.beta.messages.tool_runner(
        model="claude-opus-5-6",
        max_tokens=1024,
        tools=[desktop],
        messages=[
            {"role": "user", "content": "Open the calculator and compute 17 * 23."}
        ],
    )
    for message in runner:
        print(message)
```

**Setup.** `confirm` reaches the base class because the subclass constructor calls `super().__init__(**options)`. It is mandatory here, as `type` and `key` are enabled.

| Call | What the method receives or does | What it returns |
|---|---|---|
| `screenshot` | Captures base64 PNG data | `BetaScreenshotResult(data=data, media_type="image/png")` |
| `left_click` | `input.coordinate` is `[x, y]` | `None`; Claude reads "Clicked." |
| `cursor_position` | Reads the pointer | `BetaComputerCursorPositionResult(x=x, y=y)` |
| `left_click` | `input.coordinate` is `None`, `input.text` is `"shift"` | `None`, after a click at the cursor with shift held |
| `type` | Types `input.text` | `None` |
| `key` | Presses `input.text`, `input.repeat or 1` times | `None` |

The `[x, y]` pair in the second row counts pixels in the image from the first row. Each approval prompt names the tool by reading `context.member`.

**Shutdown.** The order inside the override matters:

```python
def close(self) -> None:
    super().close()
    self.display.close()
```

Calling the parent first guarantees that no tool call is using the desktop when its connection closes.